**Q: Can I give Claude standing directions for our whole organization? Will they work as a hard block, and will staff see them?**

Claude for Government has a setting for standing directions: **Organization instructions**, under Claude behavior on the **Config** page in the admin portal. Claude follows these instructions for everyone in your organization, in every product. None are set by default.

They are not a hard block. Organization instructions guide how Claude responds, and they are not an enforced restriction, so don't count on them to prevent an action. Members do not see the instructions in their applications.